**`mcp_toolset` entries in a Managed Agents agent**

`mcp_toolset` is the `type` of a `tools` entry that configures the tools from an MCP (Model Context Protocol) server in a Managed Agents agent object. The entry has a `mcp_server_name` string, a `configs` array and a `default_config`. Each item in `configs` describes one tool through `name`, `enabled` and `permission_policy`. `default_config` is the resolved default configuration for all tools from that server. The Claude API returns this shape from Create Agent (`POST /v1/agents`), in beta with the header value `managed-agents-2026-04-01`.